**`POST /api/v2/downtime` (Datadog API)**

`POST /api/v2/downtime` creates a Datadog downtime, a scheduled period in which monitor notifications are suppressed. The datadog-api skill in Anthropic's claude-tag-plugins repository shows this example body:

```json
{"data":{"type":"downtime","attributes":{"scope":"env:prod","schedule":{"start":"...","end":"..."},"monitor_identifier":{"monitor_tags":["*"]}}}}
```

Two attributes are required: `scope` and `monitor_identifier`. The second takes one of two forms, `{"monitor_id":<id>}` or `{"monitor_tags":[...]}`. Timestamps inside `schedule` are written in ISO-8601 with a zero UTC offset.